Dmitri maintains an open source library and sorts new issues by reading each one and deciding whether it is a bug, a feature, or a question. A Claude Code mod can hand that decision to a small model. After the mod registers a `/triage` command, a `command.run` hook with the matcher `{ command: 'triage' }` calls `$.model.complete`:

```javascript
on('command.run', { command: 'triage' }, async ($, e) => {
  const r = await $.model.complete({
    model: 'haiku',
    system: 'Reply with one word: bug, feature, or question.',
    prompt: e.args,
    maxTokens: 20,
    timeoutMs: 15000,
  })
  return { text: 'Label: ' + (r.isAnswered ? r.text.trim() : 'unknown') }
})
```

`e.args` holds the text typed after the command. A one-word reply needs few tokens, and `timeoutMs: 15000` makes the call give up after 15 seconds. Running `/triage the export button does nothing` prints an answer such as `Label: bug`. When the model doesn't answer, Dmitri sees `Label: unknown`.